Customers of a furniture brand complain that its chat assistant is slow and sounds like a different person from one answer to the next. The brand manager learns that many specialist agents sit behind the chat window and wonders whether other companies have seen this.

Two cases in Anthropic's October 22, 2026 article "Building agents: When to fold subagents into your main agent loop" are close to hers. One company found that the dozen specialist subagents inside its customer-facing agent made a consistent on-brand experience difficult to maintain and added latency that hurt the user experience. Subagents are agents with their own context window, tools, and instructions. A customer that evaluated its multi-agent harness against a single agent loop saw a roughly 2x faster runtime with the single loop. Anthropic's explanation is that multi-agent architectural complexity adds latency. Each result comes from a single company.